Priya maintains an open-source mapping library and wants an assistant that answers questions and makes code changes on her GitHub pull requests and issues. Before she writes any workflow, she needs to know which kinds of account can connect that assistant to Claude.

Claude Code Action, published as `anthropics/claude-code-action`, is a general-purpose Claude Code action for GitHub PRs and issues. It can authenticate with Claude by four methods:

1. The direct Anthropic API, which is the default
2. Amazon Bedrock with OIDC (OpenID Connect) authentication
3. Google Vertex AI with OIDC authentication
4. Microsoft Foundry with OIDC authentication

Priya can stay with the default and pass `anthropic_api_key`. If her project reaches Claude through one of the three cloud providers instead, she sets `use_bedrock`, `use_vertex` or `use_foundry` to `"true"` on the action step.